A wine-pairing app's developer is building a saved dashboard that should show only the traces Anthropic sends about Claude activity, separate from the app's own web servers and database. She has tried searching for her app's name and for "anthropic" in the service list.

When an organization adds an OpenTelemetry destination, which gives the Claude API an OTLP endpoint and credentials, the API sends a span for each model request and each tool use that it runs. In the observability platform, these spans can be found by filtering on `service.name`:

```
service.name = claude-platform
```

The exact filter syntax is whatever her observability platform uses, but the value is `claude-platform`. The same filter is the last step in checking a new destination: send a Messages API request in a covered workspace, then look for its spans under that service name.